Judge profiles, oral arguments and citation data are among the materials that Claude can reach through one plugin in the Claude marketplace, along with PACER dockets and millions of U.S. court opinions. The claim comes from the plugin's own listing, which describes a connection between Claude and the Free Law Project's legal research platform. Both the platform and the plugin are called CourtListener.